**Since the university pays for Claude for Education, I can use it to write my papers, right?**

Sponsorship doesn't change the rules. You still have to follow your university's academic integrity policies, and Claude shouldn't be used to complete assignments that you're expected to do independently. Within those limits it can help with both research and writing. On the research side, Claude can generate research questions from your topic, help analyze academic papers, find gaps in your literature review and suggest methodological approaches. For writing, it can outline papers and essays, give feedback on drafts, help with citations and bibliographies, and suggest ways to improve clarity and structure.